**Troubleshooting: an Admin on a Claude Team plan is blocked from a task**

*Symptom.* You hold the Admin role in a Claude Team organization, yet certain administrative tasks are unavailable to you.

*Likely cause.* Admin is one of four built-in roles, alongside User, Owner and Primary Owner, and many permissions are reserved for the last two. Compare your task with the cases below.

**You can't view or pay an invoice, change the billing method or add seats.** Billing is restricted to Owners and the Primary Owner. That covers viewing and paying invoices, adding or modifying billing methods, and provisioning new seats. The restriction applies on Enterprise plans too.

**You can't view usage analytics.** On Team plans, only Owners and the Primary Owner can view them. The rule is plan-specific: Enterprise plans do let Admins view usage analytics, so experience from an Enterprise organization can be misleading here.

**You can't turn Claude Duet on or off.** On Team plans this switch belongs to Owners and the Primary Owner. Deleting the organization's Claude Duet data is limited to the same two roles.

**You can't change single sign-on (SSO) or authentication settings.** Managing SSO and authentication requires the Owner or Primary Owner role on both Team and Enterprise plans.

**You can't adjust feedback settings.** These are also managed by Owners and the Primary Owner only, on both plans.

*Resolution.* Each of these blocks is the expected behavior of the Admin role. Pass the request to an Owner or to the Primary Owner, either of whom can complete any task on this list.